**A worked example is not a price list**

An engineer on an aircraft-manual lookup tool is filling in a cost spreadsheet. One row covers refused questions that get resent to a second Claude model with a large cached manual attached.

Fallback credit (beta, Messages API, `fallback-credit-2026-07-01` on both requests) shrinks that row. A refusal returns a token, and a retry that includes it pays the read price for what the first model read from cache. As an illustration, take 100,000 cached tokens and a fallback model with an input price of $5 USD per million tokens:

| Retry | Cost of those 100,000 tokens |
|---|---|
| No token | $0.625 USD |
| With token | $0.05 USD |

These amounts describe this one example. Cache read prices vary by model, so the spreadsheet needs the actual fallback model's prices. The refusal and the retry's other tokens need normal-rate rows too.